"Earlier models" is the part of `docs/deployment.md` in anthropics/commerce-agents that lists how the reference agents differ on a model before 5.5, apart from one difference the commerce-prompt-caching skill states itself. On such a model, the per-request context text is not appended as a message. It goes in a second system block, placed behind the cache mark on the static system block. As a result, the conversation is read from cache only until that context text changes.